**One bootstrap script has to serve both our MacBooks and our Linux boxes. Is there a single install line for Claude's `ant` CLI that works on both, or is it brew on one side and something else on the other?**

A single line does it. The install script for `ant`, the Claude API's command-line tool, covers macOS, Linux and Windows Subsystem for Linux (WSL):

```bash
curl -fsSL https://platform.claude.com/install/ant.sh | sh
```

Homebrew is a second option for the Macs only, for anyone who prefers managing tools that way:

```bash
brew install anthropics/tap/ant
```

Note the full formula name, `anthropics/tap/ant`. Either command gets a macOS user the CLI, so your shared script can use the curl version everywhere with no branching on the operating system.